Working with a customer relationship management (CRM) system in natural language is the purpose of one entry among the Claude marketplace's plugins. Users connect their CRM to Claude and state what they need in ordinary words. The entry, found at claude.com/marketplace/plugins/clarify and introduced with the line "Query your CRM. Create records. Ask anything.", is the plugin for Clarify.